**Risk-level assignment as a building block in a moderation system**

Risk-level assignment is a content moderation technique in which Claude, called through the Claude API, grades each comment on a scale instead of giving a yes-or-no answer. Anthropic's example scale runs 0 (no risk), 1 (low), 2 (medium) and 3 (high). The grade is what makes moderation flexible, since a larger system can take it as input and decide what happens next. That system can filter content automatically, or it can flag comments for human review, depending on the level that Claude assessed.